**Kling 3 Pro in the QuickDesign skill**

QuickDesign offers a command-line tool, `@quickdesign/cli`, that lets a person or a Claude Code agent generate AI images and videos from a terminal. Its skill, kept in the anthropics/claude-plugins-community repository on GitHub, contains a model page for Kling 3 Pro that opens with this metadata:

```yaml
slug: kling-3-pro
category: video_generate
provider: fal
status: budget
```

The page calls Kling 3 Pro a cinematic motion model and measures it against Seedance 2.0 R2V, where R2V stands for reference-to-video. Price favours Kling: according to the skill, Kling 3 Pro costs less than Seedance 2.0 R2V at most durations. Three capabilities are given up in exchange. Kling 3 Pro has no reference grammar, no audio-continuity primitive, and no native voice generation that matches Seedance quality.

Each gap has a practical form. Without a reference grammar, the model takes a single `--image` input and nothing more. Sound is available through `generate_audio`, but the skill rates the character of the voice as generally weaker than Seedance's when the clip contains speech.

The continuity gap appears when a video is built from several segments. Kling 3 Pro has no `audio_urls` continuity, so it produces a fresh voice for every segment. The skill describes multi-segment Kling video as voice-incoherent, unless the voice comes from an external pipeline that combines text-to-speech (TTS) with lipsync.